# Walkthrough: one Workflow call from input to tool result

In Anthropic's Python orchestration-mode example for the Claude API (model `claude-opus-5-6`), `Workflow` is a custom tool that runs subtasks as parallel subagents and then verifies each result. This walkthrough follows one `tool_use` block through the harness.

The `subtasks` input first passes through `normalize_subtasks`, which treats these three shapes alike:

```python
normalize_subtasks(["Check auth", "Check logging"])
normalize_subtasks('["Check auth", "Check logging"]')
normalize_subtasks("Check auth\nCheck logging")
# each returns ["Check auth", "Check logging"]
```

`json.loads` decodes the second form. It fails on the third, so `splitlines()` takes over. An undecodable string with no newline becomes a list of one. Entries are stripped, and blanks and non-strings are discarded.

Next, `run_workflow` applies the cap on how many subtasks a single call may queue:

```python
subtasks = all_subtasks[:MAX_TOTAL_SUBTASKS]
dropped = len(all_subtasks) - len(subtasks)
```

The survivors run with at most `MAX_CONCURRENT` in flight. After verification, the output is laid out in pairs so the orchestrating model can read each finding beside its check:

```text
[agent 1: Check auth]
<result>

[verify 1]
<verdict>

[agent 2: Check logging]
<result>

[verify 2]
<verdict>
```

If `dropped` is above zero, a note stating that count precedes the pairs and says to rerun the remainder in a follow-up Workflow call.

The main loop then wraps the text as the answer to the originating block:

```python
tool_results.append(
    {
        "type": "tool_result",
        "tool_use_id": block.id,
        "content": output,
        "is_error": is_error,
    }
)
```

Other `tool_use` blocks in the same response are answered in the same format, with an error result for any unknown tool name. `self.messages.append({"role": "user", "content": tool_results})` places them all in one user message, and the loop calls the API again, for at most `MAX_MAIN_TURNS` iterations per user turn.